Yesterday a developer connected her team's Azure key to the workspace behind a hiking-trail recommendation app. Today she is curious whether the key is really being called, and considers writing a polling script to find out.

Her cloud provider already records it. Once a customer-managed encryption key (CMEK) attached to a Claude Platform workspace takes effect, Anthropic's calls to the key show up in the cloud provider's audit log. The entries depend on the key having taken effect, so the **Workspace settings updated.** message in the Claude Console confirms only the settings change. With Azure Key Vault there is one prerequisite: the vault needs a diagnostic setting for the `AuditEvent` log category. Without that setting, Anthropic's key operations leave no audit trail.